An agricultural co-op is planning two Claude API features: a field-advice chat that starts as a pilot with twenty growers, and a digest of the season's soil reports that nobody will read until next week. The developer asks which class of service suits each.

Anthropic offers three service tiers. Standard is the default, meant for both piloting and scaling everyday use cases, so the chat belongs there from the pilot through to full rollout. Batch is best for asynchronous workflows that can wait or that benefit from being outside normal capacity, which describes the soil digest.

The third, Priority Tier, is not an option for this co-op. It is available only to organizations with an existing capacity commitment, and commitments are no longer for sale. Service tiers overall carry a legacy label.